**How to carry a file-based Claude prototype to AWS or Google Cloud**

Suppose a prototype on the Claude API uploads spreadsheets with the Files API, which keeps each upload in Anthropic's storage under a `file_id`. One feature sends those files in Messages API requests, and another gives them to a Managed Agents session. The team now wants to run the app on Claude Platform on AWS or on Claude Models on Google Cloud (Anthropic managed).

1. **Confirm the Messages feature.** All three platforms (the Claude API, Claude Platform on AWS, and Claude Models on Google Cloud (Anthropic managed)) support files in Messages API requests on all models. A request points to the `file_id` in a `document`, `image` or `container_upload` block. The chosen model must still support the file type in question.

2. **Confirm the agent feature.** The same three platforms also make the Files API available to Managed Agents, again on all models. Uploads can be mounted as read-only session resources under `/mnt/session/uploads`, or named by `file_id` in an `image` or `document` block of a `user.message` event. Anything the agent writes to `/mnt/session/outputs/` can be downloaded with the Files API.

3. **Plan the cleanup.** A stored file remains until someone explicitly deletes it or until it reaches its configured expiration. The Files API is not eligible for zero data retention (ZDR). Decide whether the app deletes spreadsheets when it finishes with them or relies on an expiration. Deleting is free, as are uploading, downloading, listing and reading metadata.

4. **Budget for use.** File content that goes into a Messages request is billed as input tokens, and file-related calls are limited to approximately 500 requests per minute.